An engineering manager learns that an overnight test run hit several timeouts, yet the morning report shows a single pass rate and no mention of them. He asks whether the figure can be trusted.

According to the audit checklist in Anthropic's eval-audit-and-sweep skill, from the "Picking the Right Model" workshop, the headline number is contaminated if infrastructure failures are silently scored as 0, or as "pass", and mixed with genuine answers. The failures it lists are timeouts, out-of-memory kills, API or rate-limit errors, parsing errors on the model's output, responses truncated by the output-token cap, tools that threw exceptions, crashed sandboxes and graders that failed to run.

The remedy lies in the result schema, which should carry a separate status or error field, distinct from `passed=False`. Infra failures can then be filtered, counted and retried separately, and the pass rate reflects only trials with a scorable answer.